**Worked Example: Causality in a Hypothetical Drug Trial**

Consider an imagined drug trial whose endpoint is all-cause mortality. The reasoning uses the regulations quoted in Section 8.3.6 of the FDA clinical protocol template in Anthropic's clinical-trial-protocol skill.

*Event 1: a participant dies, and nothing suggests that the drug was the cause.* The death is a serious adverse event and also a study endpoint. Under 21 CFR 312.64(b), it is reported in accordance with the protocol.

*Event 2: a participant dies from anaphylaxis.* The regulation names this as a case with evidence suggesting a causal relationship between drug and event. The investigator must report it to the sponsor immediately, even though mortality is an endpoint.

The sponsor applies 21 CFR 312.32(c)(1) to what it receives. It reports an adverse event as a suspected adverse reaction only if evidence suggests that the drug and the event are causally related, and it must report any suspected adverse reaction that is both serious and unexpected.

*Event 3: one case of Stevens-Johnson Syndrome.* A single occurrence can serve as evidence, because the event is uncommon and known to be strongly associated with drug exposure. Angioedema and hepatic injury are the regulation's other examples of this kind.

*Event 4: a tendon rupture.* This illustrates an event that is not commonly associated with drug exposure but is otherwise uncommon in the exposed population. One or more occurrences can serve as evidence.

*Event 5: a known consequence of the disease under study.* For events like this, or others that are common in the study population independent of drug therapy, the evidence described is an aggregate analysis. It would indicate that the events occur more frequently in the drug treatment group than in a concurrent or historical control group.